**Q: I assumed every routine dies when a Slack workspace is disconnected from Claude Tag. I made mine in a DM with Claude. Is it gone?**

It's still running. What happens to a routine depends on where it was set up. One that you created in a one-to-one direct message with Claude in Slack belongs to your account, so disconnecting the workspace doesn't stop it.

Routines set up in the workspace's channels are treated differently: Anthropic deletes them as part of the workspace's Claude data, along with the artifacts published from those channels, and that deletion is irreversible. Your direct-message conversations with Claude in that workspace are deleted too, even though the routine itself continues.